Every wedding toast drafted by a speechwriting app passes its automated test, yet customers keep calling the toasts flat. The app runs on the Claude API, and its test script only confirms that the couple's names and the word "congratulations" appear in the text.

The developer chose a programmatic check, meaning code such as an exact or substring match, because it is free. That is a known pitfall in grading an eval of a Claude-powered app: cost pushed the choice toward code for a property that needs judgment. Warmth in free-form prose cannot be seen by a substring match. The fix is to grade that property with a judge, for example a pairwise blind comparison, where the judge reads the input and two candidate toasts and picks the better one. Cheapness counts only among methods that measure the right thing.